**Q: We log which Claude API replies came from a fallback model by scanning `content` for a block of type `fallback`. A teammate says that can undercount. Isn't that block the flag?**

Your teammate is right. In the beta Messages API (`POST /v1/messages`), the signal that a fallback model served the response is a `fallback_message` entry in `usage.iterations`. Change your logging to check for that entry.

The `fallback` content block has a narrower job: it marks the position in `content` where a model that ran in this turn and declined gives way to the next model. When no preceding model ran and declined during the turn, there is no such boundary and no block is included. Use the block to see where a handover happened and why, and use `usage.iterations` to decide whether a fallback model answered.